`caps.thinking.types.adaptive.supported` is the Python attribute path that reports whether a Claude model supports adaptive thinking. Here `caps` stands for the `capabilities` object of a model retrieved from the Claude Models API with the Anthropic Python SDK. Because `capabilities` may be `None`, the path belongs inside an `if caps := m.capabilities:` block, which assigns `caps` and skips the read when the value is missing.

```python
m = client.models.retrieve("claude-opus-4-8")
if caps := m.capabilities:
    print(caps.thinking.types.adaptive.supported)
```